`TitledMultiSelectEnumSchema` is the Model Context Protocol (MCP) elicitation schema, version 2026-07-28, for selecting several values when each option has a display title. It requires `type: "array"` and an `items` object whose `anyOf` array holds `{ const, title }` options. That differs from `TitledSingleSelectEnumSchema`, which puts its options in a top-level `oneOf`. The remaining properties are optional.

```ts
interface TitledMultiSelectEnumSchema {
  type: "array";
  title?: string;
  description?: string;
  minItems?: number;
  maxItems?: number;
  items: { anyOf: { const: string; title: string }[] };
  default?: string[];
}
```